Claude via AWS AI Factories is an offering that Anthropic announced as available for enterprises that want to run Claude in their own data center. The deployment is dedicated to the customer, and AWS builds and operates it. Anthropic described the offering as a way to access Claude's family of models on premises, on infrastructure that AWS runs inside the customer's facility.